**What changes and what stays: comparing three Claude Code modernization uses**

Anthropic says Claude Code transforms how organizations approach code modernization by combining AI code generation with deep codebase understanding and enterprise-grade security. Three of the uses on Anthropic's code modernization page can be compared by asking what each one does to a legacy system and what it aims to keep.

| Use | What is done with Claude Code, per Anthropic | What is kept, per Anthropic |
|---|---|---|
| Legacy system analysis | Generate dependency graphs, identify dead code, prioritize refactoring | Not stated |
| Systematic transformation | Modernize the codebase to current frameworks | Critical business logic and business continuity |
| Security and compliance updates | Identify and patch vulnerabilities | Regulatory compliance patterns embedded in the legacy system |

Legacy system analysis produces information and an order of work. A dependency graph shows how components rely on each other, and dead code is code that is no longer used. Anthropic says the refactoring priorities rest on code complexity metrics and business impact, so one criterion is technical and the other concerns the business.

The other two uses each pair a change with a constraint. In systematic transformation, the framework moves forward while Claude Code, in Anthropic's words, "preserves critical business logic," so that the business continues to operate through the migration. In security and compliance updates, vulnerabilities are found and patched, while the patterns that a legacy system contains for regulatory compliance are maintained.